Thirty minutes, five roles, and one feedback app made up the plan for a live build at Code w/ Claude 2026 San Francisco, Anthropic's developer conference. The app was to go from zero to deployed within that half hour, cover the full software lifecycle, and be ready for attendees to test at the end. This billing belonged to the session given by Ivan Nardini of Google Cloud on May 6, 2026, "Building with Claude on Google Cloud."